Daniel builds firmware inside an Ubuntu distro on his Windows laptop. Since IT restricted Claude's folders, his Code session in WSL refuses to start. A colleague's session starts fine and can list files on the Windows drive.

Both symptoms follow from `allowedWorkspaceFolders`, the managed folder list in Claude Desktop on 3P (third-party). For a WSL session started under it, Desktop checks the list inside the distro, and `~` also means the distro user's home. The session needs both bubblewrap and socat in the distro to start, so Daniel installs them there.

Shell commands in such a session can read the Windows drives under `/mnt`. IT can hide those drives, apart from listed `/mnt` folders, by setting `blockReadsOutsideWorkingDirectories`, but users can re-open them. On a device with any managed configuration, WSL sessions are allowed only when `disableWslSessions` is `false` machine-wide (`HKLM`).